A software company drafts its help-center articles with Claude. The articles must meet a checklist: steps numbered, product names correct, no unexplained jargon. Right now one request says "write it and check it," and the team can't see what the check found.

Self-correction, the most common prompt chaining pattern on the Claude API, fits here. Prompt chaining means breaking a task into sequential API calls, and this chain has three:

1. Generate a draft of the article.
2. Have Claude review the draft against the criteria, here the checklist.
3. Have Claude refine the draft based on that review.

Because each step is its own call, the team can log, evaluate, or branch at any point. It can store every review, score drafts against final versions, or route an article with a poor review to a human editor before the refinement call.